Devin does the invoicing at an architecture studio that pays for a Claude Team plan. A friend on an individual plan works on QuickBooks from inside Claude, but when Devin looks for the same thing, he finds nothing.

What he wants is the Intuit QuickBooks in Claude plugin, and two conditions decide whether it shows up. The first is location: the plugin is available in the United States, where it works with all Claude plans on web and desktop. The second applies to Team and Enterprise plans only: an Owner or Primary Owner has to add both the plugin and the connector before members can use it. Devin is in Ohio, so his next step is to ask the studio's Owner to add them. Even after that, some features will depend on which QuickBooks plan the studio has.